Omar has finished writing his first bug-fixing agent and is about to run it, but he hasn't yet told it who he is. His study partner, who uses a Windows PC while Omar is on Ubuntu, is stuck at the same point.

The Claude Agent SDK, in both Python and TypeScript, authenticates with an API key. Each of them gets a key from the Claude Console and sets it as the `ANTHROPIC_API_KEY` environment variable. On macOS or Linux, Omar runs:

```bash
export ANTHROPIC_API_KEY=your-api-key
```

In Windows PowerShell, his partner runs:

```powershell
$env:ANTHROPIC_API_KEY = "your-api-key"
```

They replace `your-api-key` with the real key. The command belongs in the shell where the agent will run, because the SDK reads the key from the environment of the process that runs the agent.